Reconciling a project tracker with a local task list ends in a diff that the user reviews, choosing what gets added or completed. To build it, Claude matches titles fuzzily, so small wording differences still count as the same task and it gets skipped. New external tasks prompt an offer to add them to `TASKS.md`. Entries with no external counterpart are flagged as potentially stale, and Active entries finished externally prompt an offer to mark them done. Anthropic's productivity plugin sets out these rules in its `update` skill, in anthropics/knowledge-work-plugins.